Seeded events that seem to be missing after session creation in Claude Managed Agents (beta) have not been lost. Anything passed in `initial_events` is validated and saved, in the order given and with a server-assigned ID, ahead of the create response being returned. That response simply doesn't echo them. They are found in the session's event list, which the Python SDK exposes as `client.beta.sessions.events.list(session.id)`, where `session` is the object that the create call returned.